**Which error the caller sees when a Zoom rollback fails**

A cleanup step can fail too, and its error could replace the one that started the cleanup. The partner-built Zoom plugin's guide to creating a Zoom user and then a meeting prevents this by nesting a second try/catch around the user deletion. A failed deletion is written to the console as "Rollback failed:" and goes no further, while `throw error` passes the original provisioning error up. This nesting appears in the example function `provisionUserWithMeetingSafe`.

```javascript
} catch (error) {
  // Rollback: Delete user if meeting creation failed
  if (createdUser && error.message.includes('meeting')) {
    console.log(`Rolling back: deleting user ${createdUser.id}`);
    try {
      await deleteUser(createdUser.id, accessToken);
    } catch (deleteError) {
      console.error('Rollback failed:', deleteError.message);
    }
  }
  
  throw error;
}
```